To read tiny labels on a weather-radar site, a sailing app has `claude-opus-4-8` magnify parts of the map. The cropping code trusts whatever rectangle arrives, on the assumption that Anthropic's side has already checked it.

No such check happens. In the browser use tool (`browser_toolset_20260801`), input bounds and output conventions are stated to Claude, but the Claude API doesn't enforce them. Validation belongs to the executor, the application code that carries out each call. For `zoom`, whose `region` is `[x0, y0, x1, y1]` in viewport pixels, a Python check looks like this:

```python
def region_ok(region, width, height):
    x0, y0, x1, y1 = region
    return 0 <= x0 < x1 <= width and 0 <= y0 < y1 <= height
```

Click coordinates need the same test against your viewport. The executor also applies each member's output convention, here returning a cropped, upscaled `image`.